**Continuation messages that quote the earlier text**

A continuation message is a user message asking Claude to resume or extend a generation that stopped early. It includes the final text of the earlier response, which fills the `[previous_response]` placeholder:

```text
Your previous response was interrupted and ended with `[previous_response]`. Continue from where you left off.
```

This replaces continuation by prefill, where the partial text was sent as the last assistant turn. Claude 4.6 and later models and Claude Mythos Preview return a 400 error for that, while earlier models still support it.